A build engineer named Tomás is writing a job that should stop a merge when Claude has found a serious bug. He has the JSON from the check run, but no key in it is called "important", so he isn't sure which number to test.

In Code Review, the managed service that reviews GitHub pull requests, the first line of the `Claude Code Review` check run's Details text carries the counts:

```text
<!-- code-review-severity: {"nit":1,"normal":2,"pre_existing":0} -->
```

The `normal` key counts Important findings, the bugs that should be fixed before merging. This example has two. The `nit` key counts nits, which are minor issues worth fixing, and `pre_existing` counts bugs that were in the codebase before the pull request. Tomás should fail his gating job when `normal` is above zero, because Claude then found at least one bug worth fixing before merge.